At https://platform.claude.com/, the Claude Console gives developers a place to craft prompts and test them directly in a browser. It is among the resources Anthropic points to for getting started with Claude Platform, next to the Quickstart, which teaches how to make a first API call in minutes. The Console is distinct from claude.ai, the site for people who want to chat with Claude.